Get Workspace, the Claude API endpoint for retrieving one Workspace, can be called directly at `api.anthropic.com` with curl. The command places the Workspace ID in the URL, sends the `anthropic-version` header, and authenticates with an API key passed as a Bearer token in the `Authorization` header. The ID and the key come from the environment variables `WORKSPACE_ID` and `ANTHROPIC_API_KEY`.

```bash
curl https://api.anthropic.com/v1/organizations/workspaces/$WORKSPACE_ID \
    -H 'anthropic-version: 2026-10-21' \
    -H "Authorization: Bearer $ANTHROPIC_API_KEY"
```